Grace connected her company's OAuth server, saw Claude obtain tokens, and assumed that the console had verified who was allowed in. Her server checked signatures but never looked at which agent the token identified.

Nothing had tested that. In Claude Tag's federated agent access, the console's connection check doesn't run for token endpoints, so the subject check on an authorization server is Grace's to build and confirm.

Her server must accept only the full subjects of her organization's own agents. At minimum it must require the **Subject prefix** shown in the **Connect an authorization server** dialog, which has the form `wimse://identity.anthropic.com/org/<your organization ID>/agent/`. Pinning the `iss` and `tenant` claims is an equivalent way to make that minimum check.